**`mcp-client-2025-04-04` requests: new header, new home for tool settings**

`mcp-client-2025-04-04` is a deprecated beta header for Claude's MCP connector, which links Messages API requests to remote Model Context Protocol (MCP) servers. Migrating means sending `mcp-client-2025-11-20` instead and moving tool configuration out of the server definition into MCPToolset objects in the `tools` array. An MCPToolset supports allowlisting, denylisting and per-tool configuration. This one allows a single tool:

```json
{
  "mcp_servers": [
    {
      "type": "url",
      "url": "https://mcp.example.com/sse",
      "name": "example-mcp",
      "authorization_token": "YOUR_TOKEN"
    }
  ],
  "tools": [
    {
      "type": "mcp_toolset",
      "mcp_server_name": "example-mcp",
      "default_config": { "enabled": false },
      "configs": { "tool1": { "enabled": true } }
    }
  ]
}
```